Five Cargo features of the Anthropic Rust SDK (beta) add clients for cloud platforms: `bedrock`, `aws`, `vertex`, `google-cloud` and `foundry`. Each is an optional part of the `anthropic` crate, and the matching modules live under `anthropic::platforms`. Enabling `vertex`, the feature for Claude Models on Google Cloud (Google managed), makes this client available:

```bash
cargo add anthropic --features vertex
```

```rust
use anthropic::platforms::vertex;

#[tokio::main]
async fn main() -> anthropic::Result<()> {
    let client = vertex::ClientBuilder::from_env()
        .region("global")
        .project("my-project")
        .build()?;
    Ok(())
}
```